**Worked example: the `/quick-fix` slash command**

Anthropic's plugin-dev plugin, in the claude-plugins-official repository, includes a command-development skill with sample Claude Code slash commands. A slash command is a Markdown file with optional YAML frontmatter, and its body is written as instructions for Claude. One sample is stored at `.claude/commands/quick-fix.md`:

```markdown
---
description: Quick fix for common issues
argument-hint: [issue-description]
model: haiku
---

Quickly fix: $ARGUMENTS

**Approach:**
1. Identify the issue
2. Find relevant code
3. Propose fix
4. Explain solution

Focus on:
- Simple, direct solution
- Minimal changes
- Following existing patterns
- No breaking changes

Provide code changes with file paths and line numbers.
```

A developer invokes it with a plain description of the problem:

```
> /quick-fix button not responding to clicks
> /quick-fix typo in error message
```

The input is a phrase of several words, and the body accepts it through `$ARGUMENTS`. The skill's `/research` sample also takes a free-text description and does the same. Its `/explain` sample differs: that command writes `@$1`, applying the @ file reference syntax to the first positional argument.

The line `model: haiku` matches what the skill calls the fast execution pattern, which sets that value in the frontmatter and is meant for simple, repetitive commands.

The body gives Claude four steps in order: identify the issue, find the relevant code, propose a fix and explain the solution. It then limits the fix to something simple and direct, with minimal changes, existing patterns followed and nothing broken. The code changes are to be reported with file paths and line numbers.